GrowthBook Skills is a plugin in the Claude plugin marketplace. Its listing describes it as a set of domain skills for the full GrowthBook lifecycle, spanning three areas: feature flags, experimentation and product analytics. The skills are invoked through natural-language commands and slash commands that begin with `/growthbook:`, such as `/growthbook:gb-setup` for configuring credentials.